Claude's file tools in Claude Code gained an extra check in version 2.1.314, released October 30, 2026. They began to ask before editing the local copy of an organization's server-managed settings. The tools already asked before changing the user's own settings files, and the release gave the organization's locally stored copy that same treatment.